Claude Cowork fills gaps in a PRD (product requirements document) with reasonable guesses, so its draft needs a check before design review. The user reads the draft's goals and non-goals against what they said in Cowork's interview. They also confirm that every flagged open question is one they actually left open. Anything in the draft that they did not decide gets fixed, and then the PRD is sent.